Why hasn't the quality check started? A recipe-app developer set a target for an agent that converts five hundred recipes to metric units. The converted files look finished, but no evaluation has begun.

The target is an outcome, set with a `user.define_outcome` event in Claude Managed Agents. In a session created with `async_tools={"type": "enabled"}`, the agent starts scripts that make tool calls, and an outcome evaluation waits until no script is open or a stop ends the turn. If one script is still open, for instance because its ingredient-lookup call is waiting for the app's answer, the evaluation holds off even though the rest is done.

The place to look is open work: calls that still need a result or a confirmation, and scripts that are still running. The async tools setting doesn't cover the outcome evaluation's own thread.